# Handover memo: the scheduled digest agent and its webhooks

You are inheriting a scheduled deployment on Claude Managed Agents, monitored through webhooks.

**Status.** Webhooks are beta (header `managed-agents-2026-04-01`) on the Claude API and on Claude Platform on AWS. Session transcripts persist until deleted. The feature is ineligible for zero data retention (ZDR), apart from self-hosted Managed Agents under Legacy ZDR.

**Changing the model.** The agent uses `claude-sonnet-5-6`. The other supported models are `claude-sonnet-5-5`, `claude-sonnet-5`, `claude-sonnet-4-6`, `claude-haiku-5-5`, `claude-haiku-4-5-20251001`, `claude-opus-5-6`, `claude-opus-5-5`, `claude-opus-5`, `claude-opus-4-8`, `claude-opus-4-7`, `claude-opus-4-6`, `claude-opus-4-5-20251101`, `claude-fable-5-2`, `claude-fable-5-1`, `claude-fable-5`, `claude-mythos-5-2`, `claude-mythos-5-1`, `claude-mythos-5` and `claude-mythos-preview`.

**Reading run events.** `deployment_run.succeeded` confirms only that a scheduled run created a session. To see what the agent did, watch session events or fetch the deployment run and read `session_id` (Java `sessionId`, PHP `sessionID`, C# and Go `SessionID`). On `deployment_run.failed` no session exists, and the fetched run explains the error.

**If digests stop.** Look for `deployment.paused`. Either someone asked for the pause, or a scheduled run met an unrecoverable error, for example an archived environment or subagent. Rate limits and other recoverable failures never cause it. `deployment.unpaused` confirms that the schedule is running again.

**Retiring the agent.** Archiving it also archives the deployment and sends `deployment.archived`. If you delete it instead, this scheduled deployment lingers until its next scheduled run and is archived then. A deployment with no schedule would not be archived automatically, so you would have to archive it yourself.